**What does an evaluation harness do step by step, and does the agent modify real systems during a test?**

It doesn't touch them. In Anthropic's article "Don't let infrastructure slow down your agent build", the agent's changes during an eval are saved to a log instead of your real systems, and the graders check that log. The harness loads each test case, starts a trial on the agent runtime, runs the graders once the agent finishes, and writes the results to the observability platform where transcripts are stored. You should be able to do all of this with one command. Without a harness, an eval is an engineer running tasks by hand and pasting answers into a spreadsheet, which fails at scale and leaves runs no longer comparable.